**`EnvironmentUrl`, aggregators and handlers in the Anthropic C# SDK client**

`EnvironmentUrl` was added to the Anthropic C# SDK client in version 12.1.0, released on 2026-01-06, together with support for multipart form data. Version 12.5.0 (2026-02-12) added streaming aggregators and enabled the upload endpoint. First class handler support came to the client in version 12.25.0, released on 2026-06-05.